**`commands/document-api.md` (Skill Integration example)**

`commands/document-api.md` is the "Skill Integration" example in `plugin-commands.md`, a file of sample Claude Code plugin commands in the command-development skill of the plugin-dev plugin (repository anthropics/claude-plugins-official). It shows a slash command that draws on a plugin skill for specialized knowledge. Its YAML frontmatter gives the description "Document API following plugin standards" and hints that the argument is an API file. The body loads that file with `@$1`, where `@` is the file-reference syntax and `$1` is the first argument.

```markdown
---
description: Document API following plugin standards
argument-hint: [api-file]
---

API source code: @$1
```